Planned key rotation for the Access Transparency transparency log (beta, Anthropic's Compliance API) follows two rules. First, the new key joins the list returned by the verifier keys endpoint before it signs anything. Second, earlier keys stay on that list. The endpoint serves the public keys that sign checkpoints, the short documents committing to the log's contents, so checkpoints that a customer saved under an older key continue to verify after the rotation.